An update to a production Agent Skill should be treated as a new deployment. Two gates apply. The new version needs a full security review, the same vetting of `SKILL.md`, referenced files and bundled scripts that any Skill receives before it is deployed. The full evaluation suite, the set of representative queries that test the Skill, should also run before the new version is promoted. The rule covers every update, with no exception for minor ones.